Sending a null `budget` clears the per-run cap on a scheduled deployment in Claude Managed Agents (beta). The raw JSON is `"budget": null`, and each SDK spells it in its own way: `budget=None` in Python, `budget: null` in TypeScript, `budget: nil` in Ruby, `.budget(Optional.empty())` in Java, `Budget = null` in C#, and `--budget null` in the CLI. A deployment can receive a new budget afterward, which is not the case for a session.

```python
client.beta.deployments.update(deployment.id, budget=None)
```